"It won't give me a new one," writes a developer at a vinyl-record pressing plant, whose order-queue server is reachable by Claude. She reran the installer container with valid credentials and it declined to replace the secret.

Her deployment is an MCP tunnel (research preview on Claude Platform) on Docker Compose with programmatic access. The first thing to check is the integer in the `setup` service's `--token-version` argument: the setup binary refuses to rotate the tunnel token when that value hasn't changed.

The fix is an edit to `docker-compose.yaml`, for example turning `--token-version=1` into `--token-version=2`. The number belongs in the file, not on the command line, so that later runs of the setup component keep the new value. With the Workload Identity Federation variables and a fresh `ANTHROPIC_IDENTITY_TOKEN` exported, she continues in `mcp-tunnel/`:

```bash
docker compose run --rm setup
export TUNNEL_TOKEN=$(sudo cat data/tunnel-token)
docker compose up -d cloudflared
```